**Do I have to configure TCP keep-alive myself for the Anthropic Python SDK? And is it locked in if I want something different?**

Neither. The Anthropic Python SDK sets a TCP socket keep-alive option for you. Its purpose is to lessen the impact of idle connection timeouts, which some networks enforce by dropping connections that have been idle for a while. To override the setting, pass a custom `http_client` option to the client.

Keep-alive reduces the problem on some networks, so don't treat it as a guarantee. For longer-running Claude API requests, consider the streaming Messages API, and avoid a large `max_tokens` value on requests that don't stream.